**More cache breakpoints can only help, right? Our gateway adds two to every request it relays for Managed Agents.**

Two is over the limit under either setup. How many `cache_control` breakpoints a model gateway may add to calls from a self-hosted Claude Managed Agents server depends on `inference.provider`:

* **Default provider (`anthropic`):** This is the setup where `ANTHROPIC_BASE_URL` points at the gateway. The gateway should add none.
* **`gateway` provider:** The gateway can add one at most.

When a gateway adds more than that, some turns can fail. Turn the insertion off if you kept the default provider, or reduce it to a single breakpoint if you set `inference.provider` to `gateway`. Make the gateway change before you restart your servers.